**Design note: keeping 0 and null apart when storing Compliance API updates**

This note covers a table that stores entries from the `updates` array of `ClaudeOrganizationSettingsUpdated` activities, fetched from the Compliance API at `GET /v1/compliance/activities`. The loader keeps 0 and null exactly as received, because their meaning depends on the update `type`.

**Denied apps for computer use.** `claude_computer_use_denied_apps_changed` counts app IDs on the list of apps that Claude cannot ask to use on members' computers while that list is in use. `current_value` is always set, and 0 means the list was cleared. In `previous_value`, 0 means the organization had no list, whereas null means the stored list could not be read.

**Allowed apps for computer use.** `claude_computer_use_allowed_apps_changed` counts app IDs on the list of the only apps Claude can ask to use while that list is in use. `current_value` is always set, and 0 means the list allows no app. A null `previous_value` covers both a list that was never saved and one that could not be read.

**Claude Desktop folder lists.** In `claude_desktop_allowed_folders_changed`, `current_value` is an object that is always set. `mac_and_linux_folder_count` and `windows_folder_count` are 0 when "No folders" is chosen. Each is null or absent exactly when its partner, `mac_and_linux_all_folders` or `windows_all_folders`, is true, meaning "All folders" is chosen and that list limits nothing. Turning such a null into 0 would reverse its meaning. The partner fields are always set, and false means the list applies. A null `previous_value` means no lists were saved earlier, the earlier lists were unreadable, or another save happened simultaneously. The last two cases may record no real change.

**Required organization.** `claude_desktop_organization_required` tracks "Require this organization in Claude Desktop", which decides whether members who also belong to another organization must switch to this one. A null `current_value` means the setting is no longer set and is therefore off.